`bubblewrap` and `socat` are the two packages the Code session sandbox needs on Linux in Claude Desktop on Claude for Government. Install both on every workstation. When either package is absent, or when the sandbox cannot start for another reason, Claude's shell commands can run outside the sandbox, which is how they run on Windows, where Code sessions have no operating-system-level sandbox.